All that the maintainer of a crossword-puzzle app knows about the repository in his agent's session is its GitHub address and the folder where it shows up. He has a fresh token to install and tries to work out which of those two values the update call expects.

It expects neither. In the Go SDK for Claude Managed Agents, `client.Beta.Sessions.Resources.Update` picks out a mounted GitHub repository by resource ID, the identifier of that item among the session's resources. Listing the resources supplies it:

```go
listed, err := client.Beta.Sessions.Resources.List(ctx, session.ID, anthropic.BetaSessionResourceListParams{})
if err != nil {
    panic(err)
}
repoResourceID := listed.Data[0].ID
```

`List` takes the session ID and an empty `BetaSessionResourceListParams`. Index `0` of `listed.Data` is the first resource. He then passes `repoResourceID` to `Update` right after `ctx`.